A replaced refresh token in Sign in with Claude (beta) gets `invalid_grant` when the app tries to refresh with it. A later sign-in with offline access, the approval that lets an app keep its access, ends the earlier tokens, so an app should store only the user's newest refresh token. On this error, the app treats the user as signed out and sends them to sign in again with offline access. Where tokens are kept on each device, the user should start that sign-in, because it ends their tokens on other devices.